A developer who wants to send raw HTTP requests to the Claude API, whether from `curl` or from a different HTTP client, can authenticate them with a login that already exists on the machine. The credentials to reuse are the ones that Anthropic's `ant` command-line tool obtains when the developer runs `ant auth login`. This suits shell work; CI jobs should use Workload Identity Federation.